**I'm new to Zoom's WebSocket events and want to keep track of people being added to or removed from our account. Which events cover users?**

Five user events appear in the WebSockets event reference that ships with the Zoom plugin, a partner-built Claude plugin in Anthropic's knowledge-work-plugins repository. `user.created` is triggered when a new user is added to the account, and `user.deleted` when a user is removed from it. `user.updated` is triggered when user details are changed. The remaining pair covers activation state: `user.deactivated` fires when a user is deactivated and `user.activated` fires when a user is activated. Deactivation and removal are therefore reported as different events, and an app that cares about both needs to handle both names.